Two marketed anti-PD-L1 antibodies and the binding domain of a third went unrecognised by a structure-prediction screen and scored like non-binders. The variable regions (Fvs) of atezolizumab and durvalumab reached only 0.05 and 0.07, and 0.08 and 0.01, across their two orientations, while KN035, the PD-L1-binding domain of envafolimab (approved in China), reached 0.10. Each figure is the ipSAE interface confidence averaged over two ESMFold2 configurations and Protenix. These three misses are recorded in the back-tests page of Binder Gauntlet, Anthropic's skill for designing and checking de novo miniprotein binders.